A technique's reputation says little about a specific Claude API workload, because every workload differs. Caching, streaming or a limit could be the change under consideration, and the proof required is the same in each case. Quality has to hold according to the project's eval (its check on answer quality), and the wait has to drop according to a measurement, both on that workload. Only then does `/claude-api latency-optimize`, the claude-api skill's latency workflow, use the word "win".